The base tools of a merchant agent in the anthropics/commerce-agents reference are `load_skill`, `apply_change`, `discard_change`, `save_memory`, `recall_memories` and `present_suggestions`; every merchant agent has them. The first flow added with a `stage_*` tool, such as `stage_listing_update`, needs more. It requires the backend's `apply_change` and `discard_change`, the guardrails, and the approval surface from the decision record in the project's `CLAUDE.md`. The rules are in the commerce-merchant-operations skill.